A student's page script stops with a syntax error right after he adds a variable named after Zoom's library. The quick start in the Zoom plugin, a partner-built Claude plugin in anthropics/knowledge-work-plugins, warns about this case and marks the warning as critical: declaring `let zoomSdk` causes a SyntaxError. Its Hello World Zoom App first loads the Zoom Apps SDK with a script tag in `public/index.html`:

```html
<script src="https://appssdk.zoom.us/sdk.js"></script>
```

It then reads the SDK object from `window` into a variable with a different name:

```javascript
// CRITICAL: Do NOT use "let zoomSdk" - causes SyntaxError
let sdk = window.zoomSdk;
```

The student should rename his variable to `sdk` and make later calls through it, as the example does with `sdk.config()` and `sdk.shareApp()`.